**Restricting Claude Desktop to an organization: Mac profiles and the template**

Suppose an administrator wants a Mac to allow standard Claude Desktop sign-in only for the company's Claude organization, and the Mac already carries a machine profile for the app. That existing machine profile is where the restriction goes, under the key `forceLoginOrgUUID`. An administrator building the configuration from the Claude Desktop configuration template reaches the same key by filling in the setting labeled **Required organization**.